`srt-proxy`, the standalone HTTP proxy in Anthropic's Sandbox Runtime (srt), waits for the hello message from the decider, the separate process that approves requests, before it serves its listener. It exits in any of these cases: the lifeline (a pipe held by the host) ends, the decider's stream ends, the decider's stream breaks the protocol, or the listener fails.